When the headers for a bootstrap config fetch should come from a program and not only from fixed values, Claude Desktop on third-party (3P) deployments can run an executable to produce them. The program receives no arguments and must print a JSON object such as this one:

```json
{"Authorization": "Bearer …"}
```

Its output is kept for a few minutes before the app runs it again, and it overrides any matching static header from `bootstrapHeaders`. Give the program's absolute path as a string in `bootstrapHeadersHelper`, a key added in 1.32885.1 and read only from an MDM profile or the local configuration file.